`.CollectAsync(aggregator)` lets Claude API C# SDK code handle each streaming event while a `MessageContentAggregator` gathers the same events. The pattern has three steps: create the aggregator, iterate the collected stream with `await foreach`, and call `aggregator.Message()` once the loop has finished to obtain the final `Message`. For streams from `client.Beta.Messages`, the aggregator type is `BetaMessageContentAggregator`.

```csharp
var aggregator = new MessageContentAggregator();
await foreach (RawMessageStreamEvent streamEvent in client.Messages.CreateStreaming(parameters).CollectAsync(aggregator))
{
    // react to streamEvent
}
Message message = aggregator.Message();
```